The External Storage ID through Claude Platform on AWS is a bucket ARN when the storage's `provider_config.type` is `aws`. It replaces the `estrg_` ID and has this form:

```
arn:<partition>:s3:::<bucket_name>
```

Here `<partition>` is the partition of the bucket's region and `<bucket_name>` is the name of the bucket. The beta Update External Storage endpoint takes this value as its `external_storage_id` path parameter.